The retail and travel examples in Claude for commerce, an open-source blueprint for commerce agents on Claude, both run over fictional data. Retail's storefront offers search, comparison, plans, cart, checkout, and memory over the built-in components. Its merchant portal has a daily digest, staged restocks and listing fixes, and the analysis delegate, which runs read-only queries, over a SQL view. Travel's storefront has date-bound inventory and an itinerary component, while its merchant portal has an occupancy calendar and date-window rate moves.